# How to find why a Managed Agents turn stopped or failed

The Claude API emits OpenTelemetry spans for Claude Managed Agents sessions. These steps go from a turn, the agent's work on a session thread for one trigger, down to the model run that went wrong.

1. **Select the turn.** Filter for spans named `anthropic.session.turn`; their `gen_ai.operation.name` is `invoke_agent`. Narrow by `gen_ai.agent.id` or `gen_ai.agent.name`, which identify the agent running the thread. `gen_ai.request.model` gives that agent's model. `gen_ai.agent.description` gives its description, but it is missing for agents that have none.

2. **Read the stop reason.** `anthropic.session.turn.stop_reason` says why the turn ended, using the `stop_reason.type` of the `session.thread_status_idle` event. One possible value is `requires_action`. A missing attribute means that the thread didn't go idle.

3. **Check for a turn failure.** On a failed turn, `error.type` matches the `error.type` of the `session.error` event that ended the turn.

4. **Open the model requests.** Each child `anthropic.model_request` span stands for one run of a model. These `INTERNAL` spans have no children, and the API emits them for Messages API requests as well as for sessions. Under a turn, `gen_ai.operation.name` is `chat`; the attribute is absent only when the parent is an API request's span, which has it instead.

5. **Read the model error.** A failed model request reports its error type in `error.type`, for example `rate_limit_error`. The value is `api_error` if it failed without an error response. For the advisor tool, the value is the `error_code` of the tool's error result.

6. **Identify the model.** In a session, use `gen_ai.request.model`, the model requested. `gen_ai.response.model`, the model that ran the request, appears only on spans for Messages API requests.